**`client.beta.sessions.create` with a seeded message (Python)**

`client.beta.sessions.create` opens a Claude Managed Agents session from an agent id, an environment id, a title and, in `initial_events`, its first message. The environment comes from `client.beta.environments.create`. Both calls pass the `managed-agents-2026-04-01` beta header, and `initial_events` needs `anthropic>=0.118.0`. In this example `coordinator` is an agent created beforehand.

```python
BETAS = ["managed-agents-2026-04-01"]
env = client.beta.environments.create(
    name="curriculum-studio",
    config={"type": "anthropic_cloud", "networking": {"type": "unrestricted"}},
    betas=BETAS,
)
session = client.beta.sessions.create(
    agent=coordinator.id,
    environment_id=env.id,
    title="Unit plan: water cycle, grade 7",
    initial_events=[
        {
            "type": "user.message",
            "content": [{"type": "text", "text": "Plan a one-week unit on the water cycle."}],
        }
    ],
    betas=BETAS,
)
```